**Code review: plugin marketplace changes for Claude Desktop on 3P**

An administrator submitted changes to two plugin marketplaces, one kept in a git repository and one served over HTTPS. The catalog in the git repository, `.claude-plugin/marketplace.json`, contained this fragment:

```json
"metadata": { "pluginRoot": "./plugins" },
"plugins": [
  { "name": "expense-policy", "source": "./expense-policy" }
]
```

**Comment 1: the plugin path.** The plugin's files are in `plugins/expense-policy`. Claude Desktop on 3P doesn't add `metadata.pluginRoot` to a plugin's path, so this plugin would be missing from the **Plugins** page. Each `source` has to be `./` plus the whole path from the repository's root, written with forward slashes:

```json
{ "name": "expense-policy", "source": "./plugins/expense-policy" }
```

**Comment 2: the pins.** A pin fixes a marketplace entry to specific content. The git entry pins a commit with an abbreviated SHA, and the `url` entry sets `ref`. Either one can make an entry behave as `"available"`, and so can `manifestSha256` on a git source. The visible result would be plugins that don't install or update automatically. Use the unshortened commit SHA, remove `ref` from the `url` source, and confirm that every entry that needs a pin has a valid one.

**Comment 3: the archive location.** For the HTTPS marketplace, the change moves one plugin's archive to a different origin from the one that serves `marketplace.json`. A plugin in that position goes missing from the **Plugins** page. Serve the archive from the same origin as `marketplace.json`.